**Q:** No tracking tool on our team. A plain log file is enough for the dsar-response skill's logging step, correct?

**A:** Correct. Step 6 of the dsar-response skill in Anthropic's claude-for-legal privacy-legal plugin is logging, because Data Subject Access Requests (DSARs) get audited. If the team has a DSAR tracking tool, the record goes there; otherwise a log file works. Either way, the record covers six things: the date the request was received, the date identity was verified, the date of the response, what was produced or deleted, the exemptions claimed and the basis for each, and who handled the request.